A fallback credit token is what a refused Claude request hands back so that a retry on another model can have its cached tokens billed as cache reads. Two conditions govern it. The token exists only when the refused request itself was sent with the beta header `fallback-credit-2026-07-01`, and it expires after 5 minutes. In practice, the beta belongs on every request that might be refused, and the retry should go out inside the 5-minute window. A later retry pays the cache write price.